**What workload identity federation rules target in the Claude API**

Workload identity federation rules in a Claude API organization point at a target, and that target is a named identity belonging to a workload instead of a human. The Claude API calls this kind of identity a service account. Each one has a name that is unique inside its organization, such as `ci-deploy-bot`. To make one, call the beta Create Service Account endpoint, `POST /v1/organizations/service_accounts`, using an OAuth access token with the `org:admin` scope; Admin API keys are not accepted there.